Lena, who develops a travel-planning agent, spots an earlier revision of a remembered note containing a long block of text pasted in by mistake. She goes looking for a way to edit or delete that revision and finds neither.

In the Anthropic TypeScript SDK, such a revision is a memory version, handled by the beta resource `client.beta.memoryStores.memoryVersions`. That resource has exactly three methods, `retrieve`, `list` and `redact`, and offers no create, update or delete. The one that acts on an existing version is `redact`:

```ts
const version = await client.beta.memoryStores.memoryVersions.redact(memoryVersionID, { ...params });
```

This call sends POST /v1/memory_stores/{memory_store_id}/memory_versions/{memory_version_id}/redact and returns a `BetaManagedAgentsMemoryVersion`. Its first argument is the ID of the memory version, so Lena passes `memoryVersionID` there rather than the ID of the memory store.